**Mixed versus per-user audio in the Zoom plugin's Windows example**

The Zoom plugin in Anthropic's knowledge-work-plugins repository has a Raw Audio Capture example for the Zoom Video SDK on Windows. It names two capture modes and gives its `AudioCapture` class one handler for each, but the two handlers do very different amounts of work.

| | Mixed audio | Per-user audio |
|---|---|---|
| Stream | All participants combined into one | A separate one for each participant |
| `IZoomVideoSDKDelegate` callback | `onMixedAudioRawDataReceived(AudioRawData* data)` | `onOneWayAudioRawDataReceived(AudioRawData* data, IZoomVideoSDKUser* user)` |
| Handler | `OnMixedAudio` | `OnUserAudio` |
| Saves audio | Yes | No |

`OnMixedAudio` is the recorder. It writes to a `std::ofstream` opened with `std::ios::binary`, exits early on a null data pointer, and holds a `std::lock_guard<std::mutex>` while it works. Its write is guarded:

```cpp
if (m_outputFile.is_open() && buffer && length > 0) {
    m_outputFile.write(buffer, length);
}
```

The per-user handler is much thinner:

```cpp
void AudioCapture::OnUserAudio(AudioRawData* data, IZoomVideoSDKUser* user) {
    if (!data || !user) return;
    
    // Process per-user audio
    // Could write to separate files per user
    std::wcout << L"Audio from: " << user->getUserName() << std::endl;
}
```

If either pointer is null it returns, and otherwise all it does is print the user's name through `std::wcout`. Writing a file for each user appears only as a possibility in a comment. As written, then, the example keeps the combined stream on disk and stores none of the audio that arrives for individual users.